`created_at` and `updated_at` are the timestamp fields returned by the Claude API's Get Compliance Role endpoint. `created_at` records when the role was created, and `updated_at` records when it was last updated. Each is an RFC 3339 string in date-time format, and each can be null instead. An example pair of values:

```json
{
  "created_at": "2025-03-12T18:22:41.123456Z",
  "updated_at": "2025-03-14T09:05:17.456789Z"
}
```